**`type_`: one of two TypeScript-only rules**

`type_` is the name a TypeScript driver gives to the browser toolset's `type` member. The rule belongs to the beta browser toolset in Anthropic's TypeScript SDK, where a driver subclasses `BetaAbstractBrowserToolset20260801` and each member is a browser action. A second rule covers how members are declared: write them as class methods. The SDK finds members on the prototype, so arrow-function fields are not the form to use.